**I finally got a set of launch graphics out of Claude that my brand lead approved, after several rounds of fixes. Do I have to go through all that again next quarter?**

You don't have to start over, because Claude lets you save that process as a skill. A skill is a set of steps written down for Claude. After you have pulled material from your sources into a launch design you're happy with, and followed up to adjust, review, or improve it to your standards, you can capture the whole process. Claude can then apply the same steps the next time you make a launch design. This depends on skills being turned on for you. If they are off, keep your first message and reuse it.